A recruiter uses one offer letter for everyone and is hiring salespeople in both Miami and San Diego. The letter bars new hires from joining competitors, and he asks whether the same clause suits both.

The cold-start-interview skill of the employment-legal plugin, in Anthropic's claude-for-legal repository, uses this very contrast. When its setup interview asks what is in the standard offer letter, it adds: "Restrictive covenants vary by state — non-competes are unenforceable in California, fine in Florida." A non-compete, like the clause in his letter, is one kind of restrictive covenant.

That one-line example shows why the interview maps every state with employees and asks whether legal reviews offers that carry restrictive covenants. The plugin's README says every output is a draft for attorney review and not a legal conclusion, so a lawyer reviews, verifies and decides on his letter.